After months of prototyping with the Messages API, the solo developer of a wedding-seating planner is rebuilding it as an agent in Claude Managed Agents. Her checklist maps each old request setting to a new home, and one line has no match. The prototype, on Claude Opus 5.5, sent this with every request:

```json
{ "thinking": { "type": "adaptive" } }
```

The line has no match because none exists. A Messages API request accepts a `thinking` field that controls whether Claude thinks in thinking blocks, but an agent in Managed Agents has no `thinking` field. Managed Agents sets the thinking configuration itself.

She can strike the item and leave the setting out of the agent. For Claude Opus 5.5, Managed Agents uses adaptive thinking, where Claude determines whether and how much to think, the same mode as her prototype. Claude 4.5 models get extended thinking with an unchangeable budget.